**Am I right that the Zoom plugin's multi-platform Video SDK guide expects a rollback plan among its deliverables?**

Yes, as part of the upgrade runbook. The output checklist in "Native Video SDK Multi-Platform Delivery", a use-case guide in the partner-built Zoom plugin for Claude in Anthropic's knowledge-work-plugins repository, has four deliverables. They are a shared auth/token contract spec, platform-specific session lifecycle docs, an upgrade runbook with a rollback plan, and a known incompatibility matrix. The token contract spec is shared, while the lifecycle docs are specific to each platform. The guide is written for one Zoom Video SDK product shipped across Android, iOS, macOS, and Unity.